Consumer plans for Claude, namely Free, Pro, Max, and Ultra, sit outside legacy zero data retention (Legacy ZDR). The exclusion follows the plan across every way its customers reach Claude: the web app, the desktop app, the mobile apps, and Claude Code. Legacy ZDR is the Anthropic arrangement in which prompts and responses are not stored at rest after the API response is returned, except where law or combating misuse requires it.